Creating an Elasticsearch, Observability or Security Serverless project on Elastic Cloud, connecting to it, updating it or deleting it are all infrastructure tasks, as is managing traffic filters such as IP and AWS PrivateLink filters. The Elastic plugin for Claude groups this work of provisioning and operating Elastic Cloud infrastructure into one skill, called cloud-provisioning.